**Which models can take system context mid-session in Managed Agents?**

An agent whose primary model is Claude Sonnet 5 cannot receive appended system-level context as a session event in the Claude Managed Agents beta; the Sonnet line gains that ability at Claude Sonnet 5.5 and keeps it in later versions. Opus support begins at Claude Opus 4.8 and continues onward. Claude Haiku 5.5 qualifies, as do Claude Mythos 5, Claude Mythos 5.1, Claude Mythos 5.2, Claude Fable 5, Claude Fable 5.1 and Claude Fable 5.2. The event these models accept is named `system.message`.